Before launching a contract-drafting tool on Claude in Microsoft Foundry, a developer wants to forecast the quantity that will reach the Azure bill. The calculation has four steps and is the same on Claude Platform on AWS. Anthropic first rates token usage in USD at the standard per-model, per-feature rates, the same ones listed in Claude model pricing. It then applies any negotiated discount, converts the result to Claude Consumption Units (CCUs, the marketplace invoicing unit) at $0.01 USD per CCU, and reports the quantity to the marketplace: Azure Marketplace for Foundry, AWS Marketplace for Claude Platform on AWS. With Claude Sonnet 4.6 at $3 per million base input tokens and $15 per million output tokens, 10 million input and 2 million output tokens rate at $60. Without a discount or other pricing modifier, that converts to 6,000 CCU.